The developers at a midsize insurance software firm resisted the last new tool because it meant another window, another login and another place to check. Their CTO, Elena, wants to bring in AI agents but expects the same pushback if people have to change how they work each day.

GitLab's listing on the Claude Marketplace speaks to this under the heading "Work in the tools your teams already use." The approach it describes is to connect GitLab with Claude-powered agents. According to the listing, this lets developers stay productive without leaving their existing workflow. For Elena, the relevant point is the direction of the change: the agents are connected to GitLab, and the listing says developers remain in the workflow they have. That productivity outcome is the listing's claim, which she can put to her team as such.